**Q: Any ready-made matcher strings for Claude Code hooks? I need MCP tools, file operations, and shell commands.**

The hook-development skill in Anthropic's plugin-dev toolkit gives four common patterns. A matcher is the case-sensitive field that decides which tools a hook applies to, and MCP stands for Model Context Protocol.

```json
// All MCP tools
"matcher": "mcp__.*"

// Specific plugin's MCP tools
"matcher": "mcp__plugin_asana_.*"

// All file operations
"matcher": "Read|Write|Edit"

// Bash commands only
"matcher": "Bash"
```

The two MCP patterns are regular expressions: `mcp__.*` selects all MCP tools, while `mcp__plugin_asana_.*` narrows the selection to one plugin's MCP tools. For file operations, `Read|Write|Edit` lists three tools separated by pipes. `Bash` is an exact match for Bash commands only.